**Practice set: OpenTelemetry options in the Anthropic PHP SDK**

Each task describes a tracing requirement for a PHP application that calls the Claude API. A span is OpenTelemetry's record of one operation, and a tracer provider produces spans. Try the task, then compare with the answer.

**Task 1.** Build a tracer provider that prints every span to the console.

*Answer.* Wrap a console exporter in a simple span processor:

```php
use OpenTelemetry\SDK\Trace\SpanExporter\ConsoleSpanExporterFactory;
use OpenTelemetry\SDK\Trace\SpanProcessor\SimpleSpanProcessor;
use OpenTelemetry\SDK\Trace\TracerProvider;

$tracerProvider = new TracerProvider(
    new SimpleSpanProcessor((new ConsoleSpanExporterFactory())->create()),
);
```

**Task 2.** Create an `Anthropic\Client` that uses exactly that provider and records content in its traces.

*Answer.* Both settings go in the array given to the constructor's `openTelemetry` named argument. The content mode is nested under `traces`:

```php
$client = new Client(
    openTelemetry: ['tracerProvider' => $tracerProvider, 'traces' => ['contentMode' => 'content']],
);
```

**Task 3.** A second client in the same process should emit no spans.

*Answer.* The same argument accepts `false`, which switches spans off for that one client:

```php
$quietClient = new Client(openTelemetry: false);
```

**Task 4.** Give a single request to `claude-opus-5-6` the conversation ID `conv_42`.

*Answer.* A setting for one call travels in that call's `requestOptions`:

```php
$message = $client->messages->create(
    maxTokens: 1024,
    messages: [['role' => 'user', 'content' => 'Hello, Claude']],
    model: 'claude-opus-5-6',
    requestOptions: ['openTelemetry' => ['conversationId' => 'conv_42']],
);
```

Across tasks 2 to 4 the name `openTelemetry` appears in two roles: a named argument on the constructor, and an array key inside `requestOptions`.